**Q: Record tools in Mitratech Legal for Claude. Names?**

The Claude marketplace listing for the Mitratech Legal plugin, which works with Mitratech TeamConnect, includes these four tools named for creating, deleting or changing something:

- `create_record`
- `delete_record`
- `create_matter_involved`
- `change_project_phase`

Alongside them are record tools whose names start with get or find:

- `get_record`
- `get_record_subresource`
- `get_record_categories`
- `get_document_content`
- `find_contact_identity`

According to the listing, most of the plugin's tools only read data, and Claude asks for your approval before running any tool that creates, changes or deletes a record in TeamConnect.